Two client objects in an Anthropic Python SDK program can sit on top of one HTTP client. This happens when middleware is added for a single request: the SDK hands back a copy of the client, and that copy has no separate HTTP client of its own. The rule that follows is to skip closing the copy once the request has finished. The method that creates such a copy is `client.with_middleware()`.